`api_key_id` is the identifier that ties an upload in Claude Platform's Plugins API to the key that made it. It appears in the `created_by` field of a plugin or a version. When `created_by` is an `api_actor` and its `api_key_id` is the ID of your key, the plugin or version counts as yours. To learn the ID, read it on an earlier upload made with the same key. If several runs share that key, the ID alone does not settle the question, and `release_notes` must be compared too.